**Avoiding exposed sensitive values when leaving a beta type**

Values that a configuration marks as sensitive can show up in a plan if a resource is changed or destroyed while its move out of beta is still unapplied. The remedy is ordering: the move gets applied first, ahead of any other edit. Any resource that carries a sensitive value will plan an update that alters nothing. This warning covers skills, RBAC groups and RBAC group members moved with a `moved` block in the Anthropic Terraform provider, from version 0.4.0.